Only the facilities team at a university uses the room-booking connector regularly, and the administrator would rather it not start switched on for everyone else. In Claude Desktop on 3P, the `defaultState` field of an entry in `managedMcpServers` (the administrator's list of MCP servers) sets whether the connector starts on or off for each person. It takes `on` or `off`, and unset means `on`.

```json
"defaultState": "off"
```

This is a starting point and not a restriction: each user can turn the connector on. If the real aim is to withhold the connector, the administrator removes it or blocks its tools with `toolPolicy`. Adding `off` to a connector already in use turns it off for all users who have not switched it on themselves, scheduled tasks included. The setting does not apply to a plugin's server that matches the entry.